# Review notes on a draft adoption report

A colleague drafted a report using the **Breakdown** tab of the **Analytics** page in the Claude government organization admin portal. These comments address four sentences in the draft.

**Draft: "Members with usage shows how many people got answers from Claude."**
That describes a different figure. The **Members with usage** tile includes anyone with any usage, even members whose only action was opening Claude Desktop, and it counts up to 10,000 members. The figure based on Claude answering someone at least once in a period is **Active users**.

**Draft: "The tile disagrees with monthly active users, so one of them is wrong."**
A mismatch does not prove an error. **Active users** omits the members who only opened Claude Desktop, measures different periods, and covers one kind of seat tier at a time. Report each number under its own name.

**Draft: "Today's figures are current as of this minute."**
Remove this claim. Numbers on **Breakdown** trail by one to two hours, which sets the tab apart from **Overview**. Activity from just before the export may be missing.

**Draft: "The attached CSV always contains the whole table."**
Add the limit. **Download CSV** on this tab saves no more than 50,000 rows, so check the size of the table before making that promise.

One addition would help readers find the data themselves: mention that **Breakdown** is the tab next to **Overview** and that it is a beta feature.